**Q: We already collect Claude Code telemetry in Prometheus. How do I get a weekly report without pasting in numbers by hand?**

The anthropics/claude-code-monitoring-guide repository suggests a bash script for weekly automated reports and gives a template named `weekly-report.sh`:

```bash
#!/bin/bash
# weekly-report.sh

# Gather metrics from Prometheus
METRICS=$(curl -s "http://localhost:9090/api/v1/query?query=..." | jq '...')

# Generate report
claude -p "Using the Linear MCP, analyze our team's velocity... $METRICS ..."
```

The script calls Prometheus with `curl -s` at `http://localhost:9090/api/v1/query`, filters the response with `jq`, and stores the result in `METRICS`. It then inserts `$METRICS` into a `claude -p` prompt that uses the Linear MCP. The Prometheus query and the `jq` filter are left as `...` placeholders, so you have to write both yourself. The prompt text is abbreviated in the same way.